`ApiKey`, `AuthToken` and `ClientOptions.Credentials` are the three places a credential can be set in the Claude API C# SDK v13, the first version of the `Anthropic` package to use API version `2026-10-21`. A client holds one of them. In v12, a client with both an API key and an authentication token sent each in its own header.

```csharp
AnthropicClient client = new() { AuthToken = token };
```